Limiting a TLS exemption by source address keeps the rest of your machines under inspection and Tenant Restrictions while a Claude Enterprise MCP tunnel runs. The source addresses to use are the tunnel stack's egress addresses and no others. The destinations released from interception at the forward proxy are `maple.relay.anthropic.com` and `elm.relay.anthropic.com`, which `tunnel-client` connects to. This narrowly scoped rule is how you carry out the choice called exempting the tunnel client.